**`usage.cache_creation` in a Claude Managed Agents session**

`cache_creation` is an optional object inside the `usage` field of a Claude Managed Agents (beta) session, as returned by Create Session (`POST /v1/sessions`). It reports the tokens used to create prompt cache entries and splits them by cache TTL, the lifetime of an entry. `ephemeral_1h_input_tokens` covers 1-hour ephemeral entries, and `ephemeral_5m_input_tokens` covers 5-minute ephemeral entries. Both are optional int64 numbers.

```json
"cache_creation": {
  "ephemeral_1h_input_tokens": 0,
  "ephemeral_5m_input_tokens": 0
}
```